**Q: For an internal wiki: which models work with the advisor feature when calling the Claude API directly? Do I need separate lists per product?**

One list is enough. On the Claude API, the advisor (a model that your main executor model consults mid-generation) is in beta for the Messages API and for Managed Agents, with identical models:

- Claude Fable 5.2, 5.1 and 5
- Claude Mythos 5.2, 5.1, 5 and Claude Mythos Preview
- Claude Opus 5.6, 5.5, 5, 4.8, 4.7 and 4.6
- Claude Sonnet 5.6, 5.5, 5 and 4.6
- Claude Haiku 5.5 and 4.5

Note in the wiki that being listed doesn't make every combination valid. Each executor accepts its own set of advisors, and an invalid pair returns a `400 invalid_request_error`.